# Decision guide: which ID attribute to search by

Finding related OpenTelemetry spans from the Claude API and the Anthropic SDK means choosing the attribute that identifies the object, and knowing when it is missing.

**To group tool runner loops by conversation,** search `gen_ai.conversation.id` on `anthropic.messages.tool_runner`, the SDK's span for a Messages tool runner loop. The value is the ID that the application passes, and the attribute is absent if it passes none. The option is called `conversation_id`, with these language-specific names:

| SDK language | Option |
| --- | --- |
| TypeScript, Java, PHP | `conversationId` |
| C# | `ConversationId` |
| Go | `option.WithOpenTelemetryConversationID()` |

**To follow one message batch,** search `anthropic.message.batch.id` on `anthropic.messages.batches.<method>` spans. The search returns the successful `create`, which records the new batch's ID, and the methods that act on that batch. It doesn't return `list` or a failed `create`, since neither has the attribute. The `create` span alone also has `anthropic.message.batch.request_count`, the number of items in the `requests` array as an `int`.

**To follow a session thread** in Managed Agents, search `anthropic.session.thread.id` on `anthropic.sessions.<method>` spans. It names the thread that the method acts on.

**To follow a session resource,** search `anthropic.session.resource.id` on the same family. It names the resource acted on, or the new one for `anthropic.sessions.resources.add`.

Beyond these IDs, `anthropic.sessions.<method>` spans have the session attributes. The SDK's versions of both the session spans and the batch spans add the attributes of every SDK span for a request.